**Three connectors, all required**

Coverage policy search, diagnosis code validation and provider verification each depend on an MCP connector in the anthropics/healthcare Prior Authorization Review skill: CMS Coverage, ICD-10 and NPI respectively. The skill cannot function without the full set. Should one be unavailable, Claude's instructions in the Intake & Assessment subskill are to direct the user to the README Prerequisites, leave the subskill and go back to the main menu. The message shown in that case is headed "MCP Connector Unavailable".